**MCP tools absent from an eval run**

An MCP tool that works in an everyday Claude Code session may be unavailable under `claude plugin eval`. If it comes from one of your personal MCP servers, that is by design, since a run doesn't load those. If it belongs to the plugin, you can grant the plugin's real servers or supply a stand-in answer for the tool. Stand-ins, called mocks, are the default, and each `mocks/<server>/<tool>.md` file covers a single tool. One machine condition breaks mocked cases: the presence of `managed-mcp.json`. A suite that uses mocks has to run where that file doesn't exist.